Rob Campbell, Chief Strategy Officer at Colenso BBDO, contrasted brand.ai with other AI tools in Anthropic's case study on the Claude-powered brand management platform. "A lot of AI is built around optimization and self-serving efficiency. But brand.ai has been born with the desire to liberate," he said. Campbell went on to say that brand.ai was created for inclusivity and understanding.